**What does a complete custom output style file for Claude Code look like?**

*Could someone show a real example? I'd like diagrams before explanations, with coding unchanged.*

An output style file is Markdown, with frontmatter between `---` markers and instructions for Claude below. This one does what you describe:

```markdown
---
name: Diagrams first
description: Lead every explanation with a diagram
keep-coding-instructions: true
---

When explaining code, architecture, or data flow, start with a Mermaid diagram showing the structure, then explain in prose.
```

Here `name` sets the style name in place of the file name, and `keep-coding-instructions: true` retains Claude Code's software engineering instructions. Save the file in `~/.claude/output-styles` or `.claude/output-styles`, restart Claude Code if a terminal session is running, and then select the style.